**Pre-launch checklist for a Go backend that consumes Claude Managed Agents events**

Run through these items before shipping a service that uses the Anthropic Go SDK's beta Managed Agents API (`client.Beta`).

1. **Webhooks are verified.** The handler passes the raw request body and the headers to `event, err := client.Beta.Webhooks.Unwrap(rawBody, r.Header)`. That call validates the signature with `ANTHROPIC_WEBHOOK_SIGNING_KEY` and parses the payload. Confirm that the key is configured in the deployment, that `err` is handled, and that dispatch is a switch on `event.Data.Type`.

2. **Polling loops report failures.** Code that polls a session's events uses `client.Beta.Sessions.Events.ListAutoPaging(ctx, session.ID, anthropic.BetaSessionEventListParams{})`, which fetches further pages automatically. The loop advances with `iter.Next()` and reads `iter.Current()`, whose `Type` and `ID` describe the event. An `iter.Err()` check must follow the loop.

3. **Previews are requested.** If the interface displays agent messages while they are being produced, the event stream is opened with `EventDeltas: []anthropic.BetaManagedAgentsDeltaType{"agent.message"}`. Hand-written concatenation can be removed, because the SDK assembles the deltas through `anthropic.BetaManagedAgentsEventAccumulator`.

4. **Custom tools respect permissions.** A custom tool is one that this backend executes when the session emits an `agent.custom_tool_use` event. Wherever such calls are answered by hand, the code reads the event's `evaluated_permission` before doing anything else. Test both restrictive values: for `ask`, the tool must wait until the call has been confirmed; for `deny`, the tool must never execute and no result may be sent.